An empty `role_ids` array in the response to a Claude Enterprise group creation request is expected, because the Admin API creates groups without roles. The same response reports `source_type: "direct"`, the value for groups the enterprise makes itself, and includes the `name`, `created_at`, `updated_at` and an `rbac_group_`-prefixed `id`. Together these fields form the object returned by `POST /v1/organizations/rbac_groups`, whose `type` is `"rbac_group"`.

```json
{
  "type": "rbac_group",
  "id": "rbac_group_01UvWxYzAbCdEfGhIjKlMn",
  "name": "Design",
  "source_type": "direct",
  "role_ids": [],
  "created_at": "2026-07-09T18:00:00Z",
  "updated_at": "2026-07-09T18:00:00Z"
}
```